Turning a plain Python function into a tool that can be tested through a Claude Platform MCP tunnel (research preview) takes a server object, a decorator and a run call. In the sample, a greeting function whose `name` argument defaults to `"world"` is marked with `@mcp.tool()`, and `mcp.run` starts a stateless streamable HTTP listener on port 9000. The class behind it is `MCPServer` from `mcp.server`.

```python
from mcp.server import MCPServer

mcp = MCPServer("hello-server")

@mcp.tool()
def hello(name: str = "world") -> str:
    """Say hello to someone."""
    return f"Hello, {name}!"

if __name__ == "__main__":
    mcp.run(transport="streamable-http", host="0.0.0.0", port=9000, stateless_http=True)
```